**Q: A colleague told me Protenix is the loosest of Binder Gauntlet's three predictors on decoys. True, and did it push any decoy high overall?**

Your colleague is right about the PD-L1 back-test. In Anthropic's Binder Gauntlet skill, Protenix alone gave the highest ipSAE (interface confidence) values on the presumed non-binders: 0.44 for Top7, 0.42 for brolucizumab and 0.33 for the anti-EGFR adnectin. The decoys still scored low on "all three", the mean of Protenix and two ESMFold2 configurations. The highest were Top7 at 0.24, the adnectin at 0.22, the anti-HER2 DARPin H10-2-G at 0.16 and the brolucizumab single-chain Fv at 0.15. The other seven presumed non-binders scored 0.06 or below.